**`/CN=mcp-tunnel-ca`, the self-signed CA of a manual install**

`/CN=mcp-tunnel-ca` is the subject of the self-signed RSA 2048 certificate authority (CA) created in the manual Docker Compose flow for MCP tunnels on Claude Platform (research preview). It is valid for 3650 days. Three explicit `-addext` options make it satisfy the certificate requirements regardless of a distro's `openssl.cnf` defaults.

```bash
mkdir -p mcp-tunnel/{data,config}
cd mcp-tunnel
openssl req -x509 -newkey rsa:2048 -nodes \
  -keyout data/ca.key -out data/ca.crt \
  -days 3650 -subj "/CN=mcp-tunnel-ca" \
  -addext "basicConstraints=critical,CA:TRUE" \
  -addext "keyUsage=critical,keyCertSign,cRLSign" \
  -addext "subjectKeyIdentifier=hash"
```